`partial_json` is the field of an `input_json_delta` event that carries one fragment of a tool's arguments. On a tool with `eager_input_streaming: true`, these fragments reach a Claude TypeScript SDK stream during generation. Parsing waits until the tool's content block closes. The beta tool runner then validates a `betaZodTool` input against its Zod schema and withholds `run()` when validation fails. A `betaTool()` JSON-Schema tool gets no runtime validation and must check its input inside `run`.

```typescript
if (event.type === "content_block_delta" && event.delta.type === "input_json_delta") {
  process.stdout.write(event.delta.partial_json);
}
```